**Turning off web search and web fetch for a Claude Managed Agents agent**

*My agent only writes small Python scripts, so it has no reason to go online. I still want bash and file tools, though. Is the prebuilt toolset all or nothing?*

It's adjustable per tool. In Claude Managed Agents (beta), the `agent_toolset_20260401` type, which enables the prebuilt tools, accepts a `configs` list. Each entry names a tool and can set `enabled` to `False`. This Python SDK example switches off both web tools:

```python
from anthropic import Anthropic

client = Anthropic()

agent = client.beta.agents.create(
    name="Coding Assistant",
    model="claude-opus-5-6",
    system="You are a helpful coding assistant.",
    tools=[
        {
            "type": "agent_toolset_20260401",
            "configs": [
                {"name": "web_search", "enabled": False},
                {"name": "web_fetch", "enabled": False},
            ],
        },
    ],
)
```

Your instinct matches the recommended practice: give an agent only the tools it needs. Web search and web fetch are separate tools, so each gets its own entry.